Shoppers paste links to used-car listings into a buying assistant, and Claude reads each listing and points out questions to ask the seller. For the "How it works" screen, the developer has drafted this line: "No record of the link is kept anywhere."

The draft promises more than Claude Platform states. The assistant opens listings with the web fetch tool (`web_fetch`), which is eligible for zero data retention (ZDR). Restrictions apply to Covered Models, and versions from `web_fetch_20260209` onward are by default not eligible for Legacy ZDR or EFS ZDR. That eligibility places no obligation on the dealership or marketplace whose page gets fetched. Website publishers might retain request data, such as the fetched URLs and request metadata, according to their own policies.

An accurate line would say that the listing site receives a request and may keep details of it under that site's own policy.